**Need something to paste: Claude Managed Agents toolset, no shell, no web, everything else intact.**

This object goes in the `tools` array when you create the agent with `POST /v1/agents` (beta header `anthropic-beta: managed-agents-2026-04-01`):

```json
{
  "type": "agent_toolset_20260401",
  "default_config": {"enabled": true, "permission_policy": {"type": "auto"}},
  "configs": [
    {"name": "bash", "enabled": false},
    {"name": "web_fetch", "enabled": false},
    {"name": "web_search", "enabled": false}
  ]
}
```

The `type` keeps the built-in agent toolset, and `default_config` turns its tools on by default. The three `configs` items then remove `bash`, `web_fetch` and `web_search`. Note the `auto` permission policy: under it a tool call can pause for approval. Answer `deny` when the run is unattended, and never approve all paused calls with `allow`.